Priya builds websites for small restaurants on her own, and she pays for Claude on the Pro plan. A friend mentioned a new way to hand Claude a whole job and let it run the pieces, and she wants to know whether she can try it yet.

Her friend meant Claude Code's redesigned projects. Anthropic announced on September 17, 2026 that they were available in beta for select Pro and Max Claude Code users, with more users joining over the following week. The word "select" matters for Priya: a Pro subscription placed her among the plans covered by the beta, but on announcement day only some Pro and Max users of Claude Code had it. The group was set to widen during the week after September 17.